A new teammate files a request for an app, adds a rocket emoji to it himself and wonders why nothing happens. His team runs a copy of riv2025-long-horizon-coding-agent-demo, the archived Anthropic repository built for AWS re:Invent 2025.

In that system a GitHub issue represents a build request, but it is eligible only when it has a 🚀 reaction from an authorized approver. The repository's onboarding guide describes a team admin giving that approval. If the teammate is not an authorized approver, his own reaction does not make the issue eligible.

Once approved, he can follow progress on the issue itself, which moves through four states:

1. open
2. the `agent-building` label
3. the `agent-complete` label
4. closed